**Before my first scripted write to Claude's IP allowlist, I'm nervous about locking everyone out. Can the API tell me whether the allowlist is active and whether admins could still fix things?**

Yes. Read the list with `GET /v1/organizations/ip_allowlist` (Admin API, beta) and inspect `enforcement`. An active allowlist looks like this:

```json
"enforcement": {
  "type": "enabled",
  "admin_access": { "type": "any_address" }
}
```

An inactive one reports `{ "type": "disabled" }`.

Check `admin_access` ahead of that first write to confirm you have a way back in. It shows where allowlist managers can open the settings page. `any_address` means from anywhere, if the page is available to your organization, so test it from outside the list before depending on it. `listed_addresses_only` means only from a listed address.